Priya maintains a web project full of linting errors. She wants Claude Code to keep working through them, pass after pass, and needs to know how such a repeating run gets started. In the ralph-loop plugin, as the plugin-dev toolkit's plugin-settings reference describes it, the script `scripts/setup-ralph-loop.sh` creates the state file `.claude/ralph-loop.local.md`, and the plugin's Stop hook looks for that file to tell whether a loop is active. The script reads three positional arguments:

```bash
PROMPT="$1"
MAX_ITERATIONS="${2:-0}"
COMPLETION_PROMISE="${3:-}"
```

The first argument is the prompt to repeat. The second is the maximum number of iterations, which becomes 0 when omitted. The third is the completion promise, the text that signals the work is finished, and it is empty when omitted. Priya can therefore pass only her prompt and accept both defaults.